**What stands behind `/<name>` in a Claude Agent SDK prompt**

Sending `/compact` and sending `/code-review` look alike in a Claude Agent SDK prompt, yet different things run. The first triggers logic coded into the underlying Claude Code process, which makes it a built-in. The second is a prompt artifact shipped with Claude Code, known as a bundled skill. Two more sources can answer to a slash name: a skill directory you wrote containing `SKILL.md`, and a custom command file. All four, being run through `/<name>`, are called commands.